**Q: The throttle in our Claude proxy was tuned months ago from numbers someone copied out of the Console. How do we stop it from silently going out of date?**

Stop treating those numbers as constants. Anthropic adjusts rate limits, and a value baked into a gateway or proxy drifts away from the real one when that happens. Claude Platform's Rate Limits API lets the proxy ask for the current configuration instead: read the limits at startup, then read them again on a schedule.

With the Python SDK and an Admin API key in `ANTHROPIC_API_KEY`, the refresh step can be this small:

```python
import anthropic

client = anthropic.Anthropic()

def load_limits():
    return {
        entry.group.id: {limit.type: limit.value for limit in entry.limits}
        for entry in client.organization.rate_limits.list()
    }
```

The endpoints are part of the Admin API, so a workspace key can't make this call.